# Code review: a Python helper that marks ZDR-eligible end customers

The function below uses the Anthropic Python SDK to mark a customer of our product (an end customer) as eligible for zero data retention (ZDR) on their Claude user profile.

```python
import anthropic

client = anthropic.Anthropic()

def mark_eligible(profile_id, list_version_id):
    profile = client.beta.user_profiles.update(
        profile_id,
        policy_attestations={
            "efs_edc_20261119": {
                "type": "list",
                "eligibility_list_id": list_version_id,
            },
        },
        betas=["platform-efs-attestation-2026-11-05"],
    )
    return profile.policy_attestations
```

**The call is correct.** It takes a `uprof_` profile ID and the `elst_` ID of the eligibility list version that the customer matched, and the returned `policy_attestations` shows the mark.

**Keep the `betas` line.** For this update, the SDK and the CLI expect you to call the beta method and pass `platform-efs-attestation-2026-11-05` yourself. Don't add a beta whose name begins with `user-profiles-`. Any later code that retrieves the profile to read the mark needs this same beta.

**Check the callers.** Each `profile_id` must belong to exactly one end customer. A mark covers only the end customer who was checked, so a marked profile can't be reused for anyone else. After marking, every request for that end customer carries the profile's ID.

**Gate the function on a finished check.** Calling it tells Anthropic that we established eligibility in the way our terms require. Where the terms require records, it also says that we hold them, and Anthropic might audit them.

**Routing is separate work.** A workload that serves both eligible and ineligible end customers has to pick each request's workspace from the eligibility results. Some resources are scoped to a workspace, so a workload that changes workspaces can't reach some resources from its old one; find out which before the move.